**Post-incident review: our status reminders fired on steps where Claude had something to say**

*Context.* Our Python agent runs on Claude Sonnet 5.5 (`claude-sonnet-5-5`) through the Claude API. It counts tool-calling steps that show the user nothing and then asks Claude for a status line. Progress updates are a beta feature enabled by `thinking-display-updates-2026-08-18`.

*Cause one: the display setting.* A refactor had changed the `display` field of `thinking` to `"omitted"`. In that mode every `thinking` block arrives empty, so our silence count was wrong. The setting the count depends on is `thinking={"type": "adaptive", "display": "updates"}`, under which any `thinking` block that carries text is a progress update.

*Cause two: no ceiling.* Nothing limited how many reminders we appended. That is risky on Claude Sonnet 5.5, which can interpret frequent text following tool results as a prompt injection. A turn that stays quiet should get two or three reminders and no more.

*Fix.* We restored `"updates"` and adopted Anthropic's definition of silence. A `spoke` flag is reset to `False` on every step and flips to `True` once a non-empty `text` block or a non-empty `thinking` block has been printed. A response made only of `tool_use` blocks leaves it `False`. The counters now match Anthropic's example, with `QUIET_LIMIT = 5`, `MAX_REMINDERS = 3` and `REMINDER` holding the reminder text:

```python
if spoke:
    quiet_steps = reminders = 0
else:
    quiet_steps += 1
if quiet_steps >= QUIET_LIMIT and reminders < MAX_REMINDERS:
    messages.append(
        {
            "role": "system",
            "content": REMINDER,
            "clear_at": "next_user_message",
        }
    )
    quiet_steps = 0
    reminders += 1
```

Five silent steps now precede each reminder, and a stretch of silence triggers three at most. Any visible output from Claude resets both counters.